**Editing to the line start or to a matching bracket in Claude Code**

With the cursor on an opening parenthesis in Claude Code's vim NORMAL mode, removing everything through its matching closing parenthesis is `d%`. Changing the same span is `c%`, and copying it is `y%`. All three follow the bracket-matching motion `%` and need Claude Code v2.1.301 or later. For text that lies between the start of the line and the cursor, the motion is `0` instead: `d0` deletes that stretch, `c0` changes it, and `y0` yanks it.